**Q: To control Skip all approvals in Cowork for my organization, I change our Claude Code settings, right?**

That was the earlier behavior. Claude Desktop v4.29.0 (2026-10-27) changed Skip all approvals to follow your organization's Cowork setting instead of its Claude Code settings. A device's own Claude Code managed settings still apply.

Turning a mode off also affects existing tasks. When an admin turns Skip all approvals or Auto off, tasks in that mode drop lower at their next start or message. This change did not apply in third-party deployments, so it describes your setup only if you are outside one.